**Can we script user administration for our Claude Enterprise org?**

*Our IT team handles claude.ai invites and role changes by hand, and it's getting tedious. Is there an API for that?*

The Admin API handles it. User management for Claude Enterprise (claude.ai) organizations arrived on July 14, 2026, in beta for all Claude Enterprise organizations. It lets you:

- list members and look one up by email address
- change a member's role
- remove members
- send invites and withdraw them
- manage groups and who belongs to them
- read custom roles

Custom roles appear in this list as something you read. Group and custom-role requests also need the `anthropic-beta: ce-user-management-2026-07-13` header, while member and invite requests take no beta header.